**An override that maps a name to the same name looks pointless to me. Our Microsoft Foundry account uses the Claude API ID for the new model, so can I delete that line from our self-hosted Claude Managed Agents settings?**

Keep it. Under `foundry` (Microsoft Foundry) and `vertex` (Claude Models on Google Cloud, Google managed), a model that's newer than your server's release has to be added to `model_id_overrides`, and matching IDs don't exempt it. When your account uses the model's Claude API ID, the correct mapping has that ID on both sides, mapped to itself. The line looks redundant, but it's how you add the newer model under these two providers. Whenever you change the setting, restart your servers.